**Q: We run on Claude Platform on AWS and want to give our agent a token budget for the whole loop. What models can we pick from, and is Mythos one of them?**

The feature you want is task budgets, an advisory budget in beta through the Messages API. Mythos is not an option: no Claude Mythos model appears among those supported for task budgets on Claude Platform on AWS. Eleven models are supported there. From the Fable family, you can use Claude Fable 5.2, Claude Fable 5.1 and Claude Fable 5. The Opus choices are Claude Opus 5.6, Claude Opus 5.5, Claude Opus 5, Claude Opus 4.8 and Claude Opus 4.7. Claude Sonnet 5.6, Claude Sonnet 5.5 and Claude Haiku 5.5 complete the set.